In a fitness coaching chat app, people often fire off three short texts in a row, and every conversation opens with a greeting from the coach bot. The developer's code glues the texts together and inserts a fake first user message to keep the Claude Messages API from rejecting the history.

Neither workaround has been needed since October 8, 2024, when the Messages API loosened its turn-ordering rules. Consecutive `user` messages, or consecutive `assistant` messages, are combined into a single message instead of causing an error. The first input message also no longer has to be a `user` message. The app can send its greeting first as an `assistant` message, follow it with three `user` messages, and let the API merge those three into one.